A university IT team lets staff query a course catalog through Claude. Over the years the link has been deployed several times, and nobody remembers which deployments depend on the same certificates. One of them is now due for removal.

Removing an install of a Claude Enterprise MCP tunnel begins with settling that question. Print the certificate authority (CA) fingerprint of every install of the tunnel and record each one. The inventory includes stopped installs and any installs that share a cluster or host with another.

Target each install separately. On Helm, use its own name and cluster context. On Docker Compose, work from its own deployment directory.

The records decide a later step: each CA recorded for a remaining install must be left alone, since revoking a CA makes requests fail immediately on any install that still uses it.